**Q: I'm new to the Claude Agent SDK in Python. Since it works with Claude Code, my agent automatically gets Claude Code's system prompt, right?**

No. Claude Agent SDK for Python 0.1.0 stopped including the Claude Code system prompt by default. That breaking change gave developers full control over agent behavior. If you want the Claude Code prompt, request it explicitly through the `system_prompt` field of `ClaudeAgentOptions`, the SDK's options type, using the `claude_code` preset:

```python
from claude_agent_sdk import ClaudeAgentOptions

options = ClaudeAgentOptions(
    system_prompt={"type": "preset", "preset": "claude_code"}
)
```

Older code written for the 0.0.x releases, when the package was called the Claude Code SDK, needs this setting added after upgrading if it relied on that prompt.